**Troubleshooting: my Claude eval is too slow and expensive to re-run**

**Symptom.** Each time you want to test Claude on your eval, people have to read the outputs and score them, so every run takes a long time and costs a lot.

**Cause.** The eval depends on human grading, in which a person looks at the model's answer, compares it with the golden answer (the reference for that question) and assigns a score. The Claude Cookbook recipe "Building evals" (March 3, 2024) ranks this as the most capable method, usable on almost any task, but also as extremely slow and expensive, particularly for a large eval. Its advice is to mostly avoid designs that require it. Grading is paid for on every re-run, and evals tend to be re-run a lot, whereas writing the questions and golden answers is typically a one-time fixed cost. Fast, cheap grading should therefore drive the design.

**Fix.** Look at what role each golden answer plays.

- Where the golden answer is a mandatory exact match, code can perform the comparison and no person is needed.
- Where it is an example of a perfect answer that gives a grader a point of comparison, consider model-based grading, which means writing a grader prompt for Claude.

The recipe, whose code uses `claude-opus-4-8`, describes Claude as highly capable of grading itself. It says Claude can grade a wide variety of tasks that might historically have required humans, such as the tone of creative writing or the accuracy of free-form question answering.